# Four teams, four file stores: Files API backends on self-hosted Claude Managed Agents

The file store is the place where a self-hosted Claude Managed Agents server keeps the contents of files. One setting selects it, `files.store.backend` (`CMA_FILES__STORE__BACKEND`). Nothing is selected by default, and with nothing selected the Files API is off. These four cases show what each value asks for.

**The AWS team** wants file contents in Amazon S3. It runs with `store.backend: postgres`, sets `files.store.backend: s3`, and puts its bucket's name in `files.store.s3.bucket`. Its servers already have `AWS_REGION` in their environment, so `files.store.s3.region` picks up that value. Without the variable, the team would have to set the region explicitly.

**The Azure team** chooses `azure` and supplies two values. `files.store.azure.account` names the storage account, and `files.store.azure.container` names a container inside that account.

**The team with a GCS bucket** chooses `gcs` and fills in a single key, `files.store.gcs.bucket`, with the bucket's name.

**The single-machine team** chooses `directory`, the value for servers on one host. `files.store.directory.path` must point to a directory that exists already, so the team creates it first.

| Backend | Keys under `files.store` | Condition |
| --- | --- | --- |
| `s3` | `s3.bucket`, `s3.region` | `store.backend: postgres` |
| `azure` | `azure.account`, `azure.container` | `store.backend: postgres` |
| `gcs` | `gcs.bucket` | `store.backend: postgres` |
| `directory` | `directory.path` | Servers on one host |

None of these keys holds a credential. The server takes credentials from environment variables or from the identity that the cloud attaches to the host, never from the settings file.